**I've used web search with Claude before. Does the SciSpace plugin just pull up web pages about science, or is it something different?**

It is something different. The SciSpace listing in the Claude marketplace says to use the plugin when you need academic sources and citations rather than web pages. According to that listing, SciSpace gives Claude access to more than 280 million scholarly papers of three kinds: peer-reviewed journal articles, conference papers and preprints. The subjects it names are medicine, biology, chemistry, engineering, computer science, physics, social sciences and the humanities. Because preprints and conference papers are part of the collection, peer-reviewed journal articles are only one portion of what SciSpace covers.